**`client_tool_results` and `server_tool_results` in `anthropic_beta_agent`**

`client_tool_results` and `server_tool_results` are two read-only blocks in `anthropic_beta_agent`, the data source that retrieves a Managed Agents agent in the Anthropic Terraform provider (`anthropics/anthropic`, in public beta). Both sit under the web_fetch tool's `url_sources`, which describes the sources that contribute URLs the tool may fetch. Each block has the same four nested attributes: `all`, `except`, `none` and `only`.

```
tools.agent_toolset_20260401.configs.web_fetch.url_sources.client_tool_results
tools.agent_toolset_20260401.configs.web_fetch.url_sources.server_tool_results
```